A cloud cost manager worries that paying for an AI model across a growing engineering staff will mean coarse billing and rigid long-term commitments.

Palo Alto Networks, which runs Claude on Google Cloud, described a different experience in its Claude Platform case study. Gunjan Patel, Director of Engineering, praised Google's unit of measurement: "Google has nailed the unit measurement with GSU (Generative Service Units). They're granular, usage-based, with flexible commitment periods and pricing structures." The case study says that GSUs, combined with Google Cloud's provisioned throughput capabilities (capacity arranged in advance), enabled Palo Alto Networks to scale its AI implementation efficiently. The praise is Patel's view as a customer, from a company that had onboarded 2,500 developers at the time and was ramping up to 3,500 in the coming months.